**Handoff memo: cloud resources needed before EFS can be enabled**

To: cloud infrastructure team
From: Claude Console Organization Admin

We plan to turn on Enterprise Frontier Safeguards (EFS), currently in beta on Claude Platform, and need the following from you first.

**A storage bucket (required).** EFS can't be used without a bucket that we own. Claude Platform calls this customer-owned storage, and it accepts either Amazon S3 or Google Cloud Storage. Each provider has its own setup steps. The work counts as finished when **Test setup** passes, because no workspace can use the bucket before then. If I can't pick the bucket while creating a workspace, the test result is the first thing we check. Should it still be unavailable after passing, or should the Console fail to finish creating the workspace, I will contact our Anthropic account team.

Please choose the bucket with care. As soon as a workspace uses it, the bucket is tied to this organization, and we should plan as though that tie can never be undone.

**An encryption key (optional).** A workspace with no key of ours uses an Anthropic-managed key, so EFS can go ahead without this item. If we decide to bring our own, there are two steps. You create a customer-managed key in our key management service. It then gets registered with Anthropic under **Encryption keys**. Until both steps are done, the key can't be selected for any workspace.

**Where these get added.** Buckets and keys are both added on the Data retention page of the Claude Console, with **Organization** selected at the top of the page.